A mapped network drive, such as `Z:\`, can serve as a workspace folder in Claude Desktop on third-party (3P) on Windows. A workspace folder is a folder that the user attaches to a session so that the agent can read, create, and modify files inside it. The user picks the drive in the folder picker. A raw UNC path, written in the form `\\server\share`, is not supported, so the share needs a drive letter before it can be attached.